**Q: Is it true that Claude Code stopped filling the conversation with base64 when an MCP tool returns a PDF?**

Yes, that changed in Claude Code 2.1.69, which improved the handling of binary content from MCP tools. Tools that return PDFs, Office documents or audio were changed to save the decoded bytes to disk with the correct file extension. Before that release, the raw base64 (a text encoding of the binary data) was dumped into the conversation context. WebFetch received a related change in the same version, saving binary responses alongside the summary that it produces.